The correction-limiting prompt below is for user-facing products on Claude Opus 5, a model that narrates corrections to its earlier statements more than prior models do:

```text
Only correct an earlier statement when the error would change the user's code, conclusions, or decisions. State corrections plainly and briefly, then continue the task. For slips that change nothing for the user, make the fix and move on without noting it.
```

It keeps the corrections that matter to the user and makes them short. Harmless slips still get fixed by Claude Opus 5, but without comment.